"Why did the tone change halfway down?" a tester asked about a home-brewing recipe app. Its answers stream from Claude Opus 5, and a different model had finished this one after a safety classifier refused partway through. The developer considered holding back all text until each reply was complete.

Buffering isn't required. The app uses server-side fallback, the Claude API beta (header `server-side-fallback-2026-07-01`, field `fallbacks`) that retries a refused request on another model within one response. A streaming application can show text as it arrives, mark the point where another model takes over, and find which model answered. The app can draw a divider at the handoff and label the reply.

One warning applies if recipes use structured outputs. After a mid-stream refusal, unfinished JSON can come before the `fallback` block, so parse the last `text` block. A request with a schema might get no fallback.